**Four dated tool versions in the Anthropic Python SDK**

Four tools with dates in their identifiers were added to the Anthropic Python SDK during 2025:

- `text_editor_20250429` arrived in version 0.53.0 (2025-06-09).
- `text_editor_20250728` arrived in version 0.61.0 (2025-08-05).
- `code-execution-2025-08-26` arrived in version 0.65.0 (2025-09-02).
- `web_fetch_20250910` arrived in version 0.67.0 (2025-09-10).

The date inside an identifier is not always the SDK release date. It matched for `web_fetch_20250910`, while the other three reached the SDK after the date in their names.